Site reliability engineer Aisha already has a working agent, but it cannot reach the services she is responsible for. She wants it to watch live systems and help when something breaks, and she is looking for a worked example instead of wiring everything from scratch.

Notebook 02, the Observability Agent, in the Claude Cookbook's agent SDK tutorial series (published September 12, 2025) is the one to open. Written with the `claude_agent_sdk` Python package, it teaches how to integrate external systems via MCP servers, where MCP is the Model Context Protocol, an open-source standard for AI-tool integrations. It also covers real-time monitoring and incident response, production workflow automation, and scalable agent deployment patterns. Its examples connect the Git and GitHub MCP servers and analyze CI health, and the complete implementation is in `observability_agent/`.